In Go, an empty string `""` as a thread's parent marks the primary thread of a Claude Managed Agents (beta) session. Ruby shows `nil` for the same case, Java `Optional.empty()`, Python and Rust `None`, and the base value is `null`. All remaining threads in the list are children. Go and C# call the field `ParentThreadID`, PHP `parentThreadID` and Java `parentThreadId`; its base name is `parent_thread_id`.